**Q: Test run for nf-core/atacseq. Command? How long?**

For version 2.1.2, the nf-core/atacseq reference in the bio-research plugin (part of its nextflow-development skill, in the anthropics/knowledge-work-plugins repository) gives this test command:

```bash
nextflow run nf-core/atacseq -r 2.1.2 -profile test,docker --outdir test_atacseq
```

By that reference's estimate, the run should take about 15 minutes. It is expected to create two kinds of result: peaks, and BigWig tracks, which are the coverage files used in a genome browser. The command names `test_atacseq` as the output directory and, unlike a run on your own data, includes no `--input` samplesheet.